**The same cap on every session a deployment starts**

Suppose a Claude Managed Agents deployment starts ten sessions and none of them should spend more than $20 at public list rates. Setting an amount of "2000", since the unit is cents, on the deployment covers this, because the cap is applied to each session it launches. Deployments started accepting this setting on August 7, 2026; it is the same budget that an individual session accepts.